A backend developer on a crop-advisory service for farm cooperatives keeps a shared HTTP client for every call to Claude. Some cooperatives will soon pay for their own usage, and he is about to attach a new beta flag to all outgoing requests, just to be safe.

He can be more selective. The feature is Linked billing, in which a customer's Claude organization approves his app and pays for the usage. It is in beta on the Claude API, and its beta header is:

```
user-profiles-billing-2026-10-01
```

That header is required only on requests that send `billing_policy`. Calls that don't send `billing_policy` work without it, so his client can add the header conditionally. Supported models include `claude-opus-5-6`, `claude-sonnet-5-6`, and `claude-haiku-5-5`. Endpoints, parameters, and behavior can change during the beta.